**My MCP server is finally hosted. Where do I paste its URL in the Claude app? And is it different for a company account?**

In the Claude app, go to the Plugins page, select Add, choose Add custom connector, and enter the URL, such as `https://rooms.example.com/mcp`. An MCP server added by URL this way is what the Claude app calls a custom connector. Team and Enterprise plans work differently: an Owner of the organization enters the URL in the organization settings, under Connectors. After that, every person connects to the server once from their own list of connectors and signs in. With a room booking server, for instance, staff can then book rooms by asking Claude in a chat.